`target` is the nested attribute that describes what a federation rule targets in the `anthropic_federation_rules` data source of the Anthropic Terraform provider. The provider's documentation says to check `type` before reading the other fields. Tokens minted via a rule whose target type is `service_account` act as that service account. Inside `target.service_account`, `service_account_id` is the tagged ID of the service account to mint tokens for, and `service_account_name` is its display name at read time, ignored on writes.